Marta is planning a kitchen renovation inside a Claude project, working through cabinet styles and a rough timeline over several evenings. A week later she opens a plain chat, outside any project, to ask about paint colors, and Claude brings up something from the renovation discussions. She assumed those details were locked inside the project.

This is how Claude's memory works. Anything new that Claude remembers during work in a project is saved to that project, and when the user has memory turned on, Claude can also reference it in chats outside of projects. Marta can change that. Switching off "Use account memory," found under **Memory** on the project's page, keeps the project's memory fully separate.